**Q: We never set up single sign-on on our self-hosted Claude Managed Agents server. Does that leave us with no way to authenticate a pause request?**

You're covered. Having no single sign-on is the default, and such a server takes its server API key:

```bash
-H "x-api-key: $ANTHROPIC_API_KEY"
```

The key is also the fallback when single sign-on exists but you can't obtain a token. Be aware that the server's single sign-on settings can refuse the key.

The other option is a single sign-on token belonging to an administrator or to the person who created the agent. It travels in a different header, which replaces `x-api-key` instead of accompanying it:

```bash
-H "Authorization: Bearer $ANTHROPIC_AUTH_TOKEN"
```

After switching to a token, use that header on later requests to the server as well.